**Claude says my benchmark skill is saved. Am I done, or is there something to verify?**

One check remains. Read the skill that Claude shows you and confirm that all five inputs, meaning the material Claude works on for each benchmark item, appear written out in full. If one of them is only described, such as a line summarizing a paragraph where the paragraph itself should be, ask Claude to write that input out and save the skill again. This is the last step of the benchmark exercise in Claude Academy's beta course "AI Fluency for Scientists." Results are comparable only when the inputs are exactly the same on every run.